Scored, reproducible results for a plugin, delivered both as JSON and as an HTML report, come from running that plugin's eval suite against Claude Code. An eval suite is the collection of evaluation cases that belong to the plugin. According to the claude.com changelog, the command that performs this run and produces both outputs is the following:

```
claude plugin eval
```